An integration that manages Zoom groups themselves has five basic operations, and the Zoom plugin's granular OAuth scopes reference in anthropics/knowledge-work-plugins gives a scope for each, always ending in `:admin` or `:master`. Deleting a group maps to `group:delete:group`, updating one to `group:update:group`, and fetching a single group to `group:read:group`. Listing all groups maps to `group:read:list_groups`, while creating a group maps to `group:write:group`.